Niko Grupen, Harvey's Head of Applied AI, spoke at a May 2026 Code with Claude event about how each new wave of model capabilities required a full re-architecture of Harvey's platform. The waves were emergent reasoning, agentic automation, and planning and orchestration. As quoted in "The Claude Code guide for startups," he said: "If we hadn't been willing to say 'Hey, we need to scrap this and go agent native' we simply could not have these capabilities in our platform right now."